Aisha markets software for a small company. She opened the instructions panel of her new Claude project, typed "write good blog posts," and suspects that isn't enough. Project instructions, which guide Claude in every chat of a project, typically work best with four kinds of content: context about the work, process instructions, tone and style preferences, and specific requirements. Her revised version has one line for each:

```
This project is for creating marketing content for our B2B software product.
First consider a blog structure that will entice this audience, then write the draft.
Use a professional but conversational tone. Avoid jargon when possible.
Always include a call-to-action at the end of marketing copy.
```

Instructions can also specify an expertise level and a response style. Once Aisha clicks "Save instructions," every conversation in the project follows them.